**`cleanupPeriodDays` and checkpoint snapshots in Claude Code**

`cleanupPeriodDays` is what you set in Claude Code to keep checkpoint file snapshots for longer. A checkpoint is a restore point for files Claude edits. By default, Claude Code's retention sweep, its age-based cleanup, removes a session's snapshots about 30 days after that session last saved one. Rewinding to a checkpoint that has lost its snapshots can fail with this message:

```text
No files were restored
```